Lerato, an event planner, types into Claude for PowerPoint: "Take the venue costs from my budget workbook and put them on the pricing slide." The workbook is saved on her laptop but closed, and she expects Claude to go and fetch it.

Cross-app mode in the Claude add-ins for Microsoft 365 fits the task, with one condition. When she describes work involving several files or apps, Claude coordinates automatically, using the Excel, PowerPoint, Word, and Outlook add-ins to read from and write directly to workbooks, presentations, documents, and email threads while she stays in one place. It works only on what is currently open, though, and Claude cannot create, open, close, or switch files directly. Lerato needs to open the workbook in Excel herself, with the add-in open and "Let Claude work across files" turned on, and then repeat her request from PowerPoint.